Managing meetings and resources is a job for Zoom's REST API, and receiving asynchronous events is a job for Webhooks. In the Zoom plugin's guidance for Claude on bot projects, both are added only when a bot needs them. The core implementation path is the pair of Meeting SDK and RTMS. This division is set out in steps two and three of the `/build-zoom-bot` skill in the `anthropics/knowledge-work-plugins` repository.